A hands-on workshop built around one real feature is how Anthropic's Applied AI team has an engineering organization put an AI-native process into practice: the feature is run through the new process during the workshop. Guidance on how to do this is given in "From Claude Code to an AI-native SDLC", an Anthropic webinar on the software development lifecycle that can be watched on demand.